Files that an agent leaves in `/workspace` remain on a Kubernetes deployment of self-hosted Claude Managed Agents even after the sandbox stops for idleness, since they live on a volume belonging to the session. The end of the session is one point at which that volume stops being kept. The other is under your control: an idle limit that you set.